"Long-Running Hooks" is one of the common pitfalls that the advanced reference of the plugin-dev plugin's hook-development skill warns Claude Code plugin authors about. Its bad example is a hook that takes 2 minutes to run, represented by `sleep 120`. According to the reference, such a hook will time out and block the workflow.

```bash
# BAD: Hook takes 2 minutes to run
sleep 120
# This will timeout and block the workflow
```